A wine-pairing advisor built on the Claude API has an eval of 90 dishes, and 30 of them have passed in every round so far. The developer would like to retire those 30 and finish each run sooner.

Eval hill-climbing, the loop behind `/claude-api hillclimb` that changes a Claude-powered app and re-scores it on a fixed eval, keeps them in. Each round applies one change to the actual files in the codebase and then runs the full eval, meaning every case at the chosen rep count (the number of repeats per case). A score over 60 dishes cannot be set beside an earlier score over 90. Running all 90 every round keeps each score in the history directly comparable with every other. For a faster pass, the developer can raise the runner's concurrency up to the rate limit, provided retries back off with jitter.